The Fable values of the `model` parameter in the Claude Messages API are `claude-fable-5-2`, `claude-fable-5-1` and `claude-fable-5`. The first is built for the most ambitious work in coding, enterprise workflows and the sciences. The second is described as frontier intelligence for ambitious tasks across coding, scientific discovery and enterprise workflows. The third is described as the next generation of intelligence for the hardest knowledge work and coding problems.

```json
{
  "model": "claude-fable-5-2",
  "max_tokens": 1024,
  "messages": [{"role": "user", "content": "Hello, Claude"}]
}
```